**I want a guaranteed second opinion before my agent's riskiest step. Any setting for that?**

Yes, forced tool use. On that Messages API request, point `tool_choice` at the advisor tool (beta, header `advisor-tool-2026-03-01`), and the executor, your main model, calls the advisor model:

```json
{"type": "tool", "name": "advisor"}
```

The parameter is spelled `toolChoice` in the Java and PHP SDKs and `ToolChoice` in C# and Go.

Check two things first, because either one makes the API return `400 invalid_request_error`. One is an executor model that rejects forced tool use. The other is manual extended thinking, meaning `thinking: {type: "enabled"}`, used in place of adaptive thinking. If either applies, prompting is the remaining route, and it does not guarantee a call.